**Q: I came across something called Civic IQ while browsing Claude plugins. What is it?**

Civic IQ is a listing in the Claude marketplace, found at claude.com/marketplace/plugins/civic-iq. The listing describes it as "Sales intelligence for selling to US state and local government." Four kinds of information are named up front: open RFPs (requests for proposals), pre-RFP meeting signals, agency contacts and vendor spend. The meeting signals are projects that agencies discuss in public council and board meetings, and vendor spend shows which vendors agencies pay and for what. Using it requires a Civic IQ account. There is a free plan, although vendor spend and several other features belong to the paid plans.